**Isn't Rubrik Code Guardian just another scanner that hands over a long list of unrelated flaws?**

No, going by its Claude Marketplace listing. Rubrik Code Guardian, an AI code security service powered by Claude, has a feature called attack path discovery that is presented as the alternative to that kind of output. It shows where separate weaknesses link into a real route to a customer's systems, "instead of a long list of isolated flaws," in the listing's words. What a team sees is the connection between weaknesses, which Claude traces the way an attacker would while reviewing a secure copy of the code.